**Letting all agents, or chosen agents, into Google Cloud**

To grant Google Cloud access to every Claude Tag agent in an organization through federated agent access, either test the mapped organization with `attribute.org == "<your organization ID>"` (this needs `attribute.org` mapped from `assertion.tenant`) or match the start of the subject:

```
assertion.sub.startsWith("wimse://identity.anthropic.com/org/<your organization ID>/agent/")
```

To admit only chosen agents, list their complete subjects, make sure the agent making the request is on that list, and verify first that every entry begins with that prefix, called the **Subject prefix**. Whichever rule you choose goes in the workload identity provider's attribute condition.